**Q: I keep seeing "RAG" mentioned in guides about building apps with Claude. What is it, in plain terms?**

RAG stands for Retrieval Augmented Generation, a technique for working with large documents. You break the documents into smaller pieces, called chunks. When a question comes in, you give Claude only the chunks that are most relevant to that question, and the rest of the document stays out of the prompt. Picture a long financial report divided into parts such as the Balance Sheet, Risk Factors and Strategy Outlook. A question about one topic pulls in the part that covers it, so Claude answers from a short, focused excerpt instead of reading the whole report each time.